Agent identity is the Claude Tag concept that describes who Claude acts as in Slack channels. Claude acts under its own service accounts, which an admin provisions, and not as the person who asked. Claude Tag connectors authenticate the agent itself, not any person. What Claude can reach is set per channel, so all members of a channel work with the same access. Claude can also use your personal connectors there for your own tasks, after you allow it.